Comparing outputs from a Python library and its TypeScript port, a data engineer named Yusuf sees numbers printed differently: `1e-05` against `0.00001`, and a whole-valued decimal without its trailing zero. He needs to know which differences count as failures.

Amendment A2 (post-stress-test) to the run1-toml Translation Rulebook in anthropics/code-migration-kit-with-claude-code set the number rules for toml 0.10.2. Non-finite floats must format exactly as `nan`, `inf` or `-inf`, and no TODO is allowed there. Exponent-form differences such as Yusuf's first case are accepted with a marker and parity-normalized, meaning they are evened out when the two outputs are compared. Dispatch between int and float uses `Number.isInteger`, not `isSafeInteger`. Integral floats lose their ".0", which is likewise accepted and parity-normalized, so that covers his second case.